**Briefing: Schema Management, Change Tracking and Tool Verbs in the Merchkit Plugin for Claude**

Merchkit, a product catalog plugin in the Claude marketplace, handles the structure of a catalog as well as its contents. Its listing says users can manage taxonomy and schema by inspecting and editing four things: attribute definitions, acceptable values, AI generation instructions and attribute classes. Users can also track and audit changes that team members make to the product catalog.

The plugin's tool names each begin with a verb, and sorting by that verb gives a compact view of all 24.

- **create (4):** `create_attribute`, `create_attribute_class`, `create_entity`, `create_grid_view`
- **get (7):** `get_attribute`, `get_attribute_class`, `get_completeness`, `get_entity`, `get_grid_view`, `get_job`, `get_references`
- **list (8):** `list_attribute_classes`, `list_attributes`, `list_channels`, `list_entities`, `list_events`, `list_grid_views`, `list_jobs`, `list_variants`
- **update (3):** `update_attribute`, `update_attribute_class`, `update_entity`
- **reorder (1):** `reorder_grid_views`
- **set (1):** `set_grid_view_column_visibility`

Attributes, attribute classes and entities are the three subjects that appear under all four of create, get, list and update. Grid views appear under create, get and list, and they are the subject of both the reorder tool and the set tool. Jobs appear twice, as `get_job` and `list_jobs`. Completeness and references appear only under get, while channels, events and variants appear only under list.

According to Merchkit, any tool that writes shows a preview of the exact change before applying it, and the write waits for the user's confirmation.